**Telling a bad request from a missing customer profile in a link check**

A request that names a user profile that doesn't exist and a request that is built incorrectly get different answers when an app checks whether a customer is linked. In Claude Platform OAuth's Linked billing, which is in beta, the nonexistent profile produces `404`. An omitted beta header, or an `oauth_app_id` that isn't shaped like a client ID such as `clid_01ABcDeFgHiJkLmNoPqRsTuV`, produces `400`. Both codes come from the status check, `GET /v1/user_profiles/{id}`.